A university IT developer wants a lecture to show as live on a department dashboard as soon as the professor opens the Zoom room, and he needs to know what to save at that moment. The meeting-events webhook example in the partner-built Zoom plugin (anthropics/knowledge-work-plugins) handles the `meeting.started` event by creating the meeting's state from `payload.object`. It stores `topic`, `host_id` and `start_time`, an empty `participants` array for later joins to fill, and the status `in_progress`. Here `meetingState` is a `Map` keyed by meeting ID:

```javascript
const { object } = payload;

meetingState.set(meetingId, {
  topic: object.topic,
  host_id: object.host_id,
  start_time: object.start_time,
  participants: [],
  status: 'in_progress'
});
```

For more context, the handler can optionally call `getMeetingDetails(meetingId, accessToken)`, which fetches the meeting from Zoom's REST API. That call is commented out in the example.